The sole engineer at a board-game café chain has a shell profile that exports a gateway address and an auth token for a side project. Every new terminal picks them up, including the one meant for upgrading the event-booking agents, which run on self-hosted Claude Managed Agents with Docker Compose.

Those leftover values matter. If they stay set, Compose passes them to your server, and the server uses them for model calls. Clear all three variables in the terminal where you run Compose commands:

```bash
unset ANTHROPIC_BASE_URL ANTHROPIC_API_KEY ANTHROPIC_AUTH_TOKEN
```

Do this while setting up the terminal, before the upgrade's Compose commands. The check for running sessions belongs in a second terminal, one that points to your server, so the Compose terminal stays clean.